Audio engineers at a podcast network are tired of acting as messengers for Claude. They copy episode records out of the scheduling system, run a loudness-checking program in a terminal themselves, and remind each other to do a check before Claude touches any tool.

Three components of a Claude Enterprise plugin, the package that extends Claude for an organization's members, cover these chores. An MCP server is a Model Context Protocol connection from Claude to tools and data in another system, which fits the scheduling records. A CLI is a command-line program that the plugin lets Claude run, which fits the loudness checker. A hook is an action that runs automatically when an event occurs in a session, such as before Claude uses a tool, which replaces the reminder.

A plugin accepts any combination of components, so the network can package these together. Only Claude Enterprise organizations can manage it through the Plugins API.